Tavily is a plugin listed in the Claude marketplace. Its stated purpose is building AI applications with real-time web data, using Tavily's search, extract, crawl and research APIs. Inside Claude Code, the plugin takes the form of a suite of skills for searching, extraction, crawling and research. Those skills are powered by the Tavily CLI, Tavily's command-line interface, and they bring real-time web intelligence into Claude Code.